**I'm alerting on `artifact_app_permissions_enabled` in Claude's compliance feed. That covers artifact apps asking for full computer access too, right?**

No, those are two settings with two update types. In the feed from `GET /v1/compliance/activities`, `artifact_app_permissions_enabled` records a change to the organization setting that lets installed artifact apps ask members for desktop features, such as notifications and keyboard shortcuts. Full access is tracked by `artifact_app_full_access_enabled`, which records a change to the setting that lets installed artifact apps ask members for full access to their computer.

Both types appear in the `updates` array of a `ClaudeOrganizationSettingsUpdated` activity, each with optional `current_value` and `previous_value` fields that are boolean or null. To catch changes to full access, add the second type to your alert:

```json
{
  "type": "artifact_app_full_access_enabled",
  "current_value": true,
  "previous_value": false
}
```